**If a message thread 404s because the customer's user profile ID changed, must I rebuild the conversation by hand?**

Not if you use the Claude SDK's thread helper. On the Claude API, a request to continue a message thread returns `404` after a switch between a `passthrough` user profile ID and any other ID, or no ID. A `passthrough` user profile has its `access_type` set to `passthrough`, as for a company that buys API access from you. When that `404` occurs, the thread helper replays the conversation in a new thread.

The same switch can also make the API drop earlier thinking blocks. To avoid both effects, send one `passthrough` ID on every request in the conversation.